`setVideoParams` is the method on an `@zoom/rtms` client that configures the video an app receives over RTMS, Zoom's channel for live meeting media. The RTMS SDK quickstart in the partner-built Zoom plugin, part of the anthropics/knowledge-work-plugins repository, demonstrates it with five numeric settings: raw video content, the H.264 codec, HD resolution (720p), 25 frames per second, and a stream of the single active speaker.

```javascript
client.setVideoParams({
  contentType: 3,    // RAW_VIDEO
  codec: 7,          // H.264
  resolution: 2,     // HD (720p)
  fps: 25,
  dataOpt: 3         // Single active speaker
});
```